**A placeholder answer to stop the alarm**

The developer behind a hotel concierge chatbot wanted overdue alerts to go quiet, so she sketched an automation: whenever Anthropic sends a notice about flagged messages, reply "nothing found" immediately and correct the answer once a human has looked.

That plan fails on Claude Platform. The notice is a Safety Case, and the Safety Cases API (in beta, part of the Compliance API) treats a response as final. Sending one closes the Safety Case, and the answer can't be revised afterward. A different valid response to the closed case returns a 400 error.

Reverse the order. Have the automation read and save the flagged messages listed in the case's `transcripts` as soon as it arrives, since messages expire. Let reviewers finish their investigation, and only then respond, within 7 calendar days of the Safety Case's `created_at`.